The `filesystem` entry is the stdio (local process) example in the plugin-dev mcp-integration skill for Claude Code plugins. It configures a Model Context Protocol (MCP) server with `npx` as the command, passes the package `@modelcontextprotocol/server-filesystem` in `args`, and sets `LOG_LEVEL` to `debug` in an `env` block. The `/allowed/path` argument is a placeholder.

```json
{
  "filesystem": {
    "command": "npx",
    "args": ["-y", "@modelcontextprotocol/server-filesystem", "/allowed/path"],
    "env": {
      "LOG_LEVEL": "debug"
    }
  }
}
```